**`output_config.effort` and its defaults**

`output_config.effort` controls how deeply Claude Opus 5.6, Claude Sonnet 5.6 and Claude Opus 5.5 think, all models where thinking is always on. Its default on these three is `medium`. Claude Opus 5 differs, with a default of `high`. This Claude API TypeScript request raises Opus 5.6 above its default:

```typescript
const response = await client.messages.create({
  model: "claude-opus-5-6",
  max_tokens: 16000,
  output_config: { effort: "high" },
  messages: [{ role: "user", content: "What is 27 * 453?" }],
});
```